`client.beta.agents.archive` and `client.beta.sessions.threads.archive` are the Python and TypeScript SDK methods that retire agents and session threads in Managed Agents (beta). Neither resource has a `delete` method beside them. Go follows the same pattern with `client.Beta.Agents.Archive` and `client.Beta.Sessions.Threads.Archive`. For an agent, meaning a saved configuration that sessions run from, the call is permanent and has no unarchive counterpart.

```
client.beta.agents.archive             # Python, TypeScript
client.beta.sessions.threads.archive   # Python, TypeScript
client.Beta.Agents.Archive             # Go
client.Beta.Sessions.Threads.Archive   # Go
```